**From your laptop to a workload: switching credentials**

Suppose you first run Claude Platform's end-customer eligibility check for zero data retention (ZDR), the check of which of your customers qualify, from your own computer, then hand it to a workload. The first setup authenticates through CLI sign-in. The second calls for a Workload Identity Federation token scoped to `workspace:developer`. In both setups, the credential must hold the developer role or one above it.